The `budget` object is an optional field passed when creating a session in Claude Managed Agents (beta), where a session is an agent instance running within an environment. It sets a hard ceiling on the session's list cost. The platform prices everything the session consumes at public list rates and keeps a running total. Once that total reaches the budget's `max_list_cost`, the session stops issuing new model requests. The amount inside `max_list_cost` is counted in US cents, so `"500"` is a $5 ceiling.